**Where do I attach a file in the Claude Desktop Code tab? Also looking for plugins and not seeing a menu for them.**

Both are behind the same control. Click the **+** button next to the prompt box, the field where you type your task. It gives you file attachments, skills, connectors, and plugins, so your file and your plugins start from that one click.

The prompt box's **+** menu also has a **Permission mode** option, which is one of the two places to choose how much autonomy Claude has. The other is the mode selector in the row under the prompt box.